**Pairing session: a desktop editor adopts Sign in with Claude**

*Two developers plan the beta sign-in flow for an editor that also ships a CLI.*

**Ana:** Our server could take the callback while the editor polls for the outcome.

**Tom:** That lets anyone start a sign-in, hand the link to someone else, and become that person once they approve. `state` would match throughout. The editor has to create and keep `state`, `nonce` and the code verifier, open the authorization URL in a browser, catch the callback, and check `state` and `iss` itself.

**Ana:** Catch it where?

**Tom:** Desktop and CLI apps can use a local redirect URI.

**Ana:** Some CLI users work over SSH. Could they paste the callback URL into the terminal?

**Tom:** No. Nobody gets to paste that URL, or a code taken from it, into the app. Those users forward the local redirect URI's port.

**Ana:** We're a confidential client, authenticating with a client assertion, the short-lived JWT from our identity provider. Can the editor use a pushed authorization request to keep the values out of the browser?

**Tom:** That request needs the assertion, and the editor doesn't have it. The values go in the authorization URL.

**Ana:** Then who exchanges the code?

**Tom:** Our back end does Steps 3 to 5: the code exchange, ID token validation, and creating or linking the account. The editor sends it the code, code verifier, `nonce` and redirect URI, and our session comes back in the response body rather than as a cookie. A public client, which has no assertion, would run those three steps inside the app.